Some of the meeting recaps that Darnell's server requests from the client's model end mid-sentence. His workaround checks whether the last character is a period.

The Model Context Protocol (MCP) reports the cause directly. The `CreateMessageResult` that a client returns for `sampling/createMessage` has an optional `stopReason`, giving the reason sampling stopped if it is known. The standard values are:

- `"endTurn"`: the assistant's turn ended naturally
- `"stopSequence"`: a stop sequence was encountered
- `"maxTokens"`: the maximum token limit was reached
- `"toolUse"`: the model wants to use one or more tools

Darnell can test for `"maxTokens"` to spot recaps that hit the limit. His code must also tolerate a missing field and unfamiliar values, because `stopReason` is an open string that allows provider-specific reasons. `CreateMessageResult` has been deprecated since protocol version 2026-07-28 (SEP-2577) and stays in the specification for at least twelve months.